November 13, 2026 is the cutoff for skills built with Claude in an Enterprise organization. A skill made with Claude and saved before that date continues to work without having been checked for malicious content, until someone saves a new version, which does get checked. Apart from that exception, every save of a Claude-created skill triggers the check known as skill and plugin scanning.